**Decision guide: choosing a model by context size in Claude Cowork**

Use this guide when you work in Claude Cowork on a paid Claude plan (Pro, Max, Ultra, Team or Enterprise) and the context window, meaning the number of tokens the model can take in, is the deciding factor. Sizes are set per model and per product, so a figure you remember from chatting with Claude or from Claude Code may be wrong here.

**If you want the largest window**, choose a model with 1M tokens in Cowork: Claude Fable 5.2, Claude Fable 5.1, Claude Fable 5, Claude Opus 5.5, Claude Opus 5, Claude Opus 4.8, Claude Opus 4.7 or Claude Sonnet 5.5.

**If you are considering Claude Sonnet 5**, allow for its exception. It also has a 1M token window in Cowork, but it automatically compacts the conversation at 500K tokens.

**If 500K tokens is enough**, Claude Haiku 5.5 fits, because that is its Cowork window.

**If the work fits in 200K tokens**, Claude Opus 4.6, Claude Sonnet 4.6 and Haiku 4.5 are also options. All three have the 200K window in Cowork.

**If you are moving work over from another product**, look the model up again. Claude Opus 4.6 has 500K tokens in chat and up to 1M in Claude Code, yet only 200K in Cowork. Picking Claude Opus 4.7 in Cowork instead of Claude Opus 4.6 raises the window from 200K to 1M tokens.